**Can an async tool call be reopened? I sent the final result for a data sync, and a straggling warning showed up a minute later.**

No, the call is over. With async tools on the Messages API, you answer a call with `status: "running"`, optionally send more running results as progress updates, and finish with a final result. After that final result, your application sends no more `tool_result` blocks for that `tool_use_id`, and it drops any output that arrives later, including your warning.

If your sync may still produce output, keep the call open instead: send what you have as a late result with `status: "running"`, say in `content` that the work is still running, and send the final result only when you mean to end the call.